Midway through reviewing a target company's contracts, a junior in-house lawyer needs her tool to know which calls are hers and which go up to someone senior. The corporate-legal plugin in Anthropic's anthropics/claude-for-legal repository learns this from the escalation question in Part 1 of its cold-start interview, the setup skill. The question asks who signs off when a review finds something needing someone more senior, such as a novel issue in diligence, a materiality threshold decision or a consent matter with director conflicts. She can give a name, a role (the GC, her partner, the deal lead), or say "I decide myself." The answer is how the plugin knows when to say "you can handle this" versus "loop in [X]." It feeds the escalation routing of /diligence-issue-extraction, /material-contract-schedule, /written-consent and every other skill in the plugin.